**I'm new to running Claude Managed Agents on our own server. One of our agents misbehaved, and I'd like to save what a session wrote before it's cleaned up. How do I get at the files?**

You have two routes to a self-hosted session's `/workspace` files. You can copy them from the session's container or pod while it's running, or you can mount the session's `/workspace` volume read-only and copy from the mount. Keep in mind that pausing the agent ends its sessions' sandboxes, so the running container or pod may no longer be available after a pause. For the mount, the volume is named `<project>-ws-<session-id>` on Docker Compose and `workspace-<sandbox-name>` on Kubernetes. With either route, use a copy tool that doesn't follow symbolic links, such as `tar`.